**I'm fairly new to this API. I think I can read the fallback Claude Code managed settings with a GET on `rbac_group_default`. Have I got that right?**

Yes. Anthropic's beta organization API has an endpoint called Get RBAC Group Default Claude Code Managed Settings for this purpose:

```
GET /v1/organizations/claude_code/managed_settings/rbac_group_default
```

The request retrieves the default Claude Code managed settings. What you call the fallback is the set of settings that applies in `rbac_groups` mode to members who belong to no RBAC Group in `rbac_group_order`. If you want to see what those members receive in that mode, this is the call to make. Changing the default uses POST on the same path.